The Google Drive integration lets a user hand Claude a contract that is stored in Drive. There are three steps. First, enable the Google Drive integration. Second, click the (+) button in Claude's chat bar to browse through the Drive files. Third, select the contract that needs redlining, meaning the one to be marked up with proposed edits. Claude then has the agreement as context for the review.